instagram-caption-cta is a skill in the Instagram Posts Skills - Automations.app plugin, which appears in the Claude marketplace on claude.com. As listed, it drafts new captions for static Instagram feed posts or improves existing ones. The captions it works toward have an effective first line, a readable body, a truthful call to action (CTA), appropriate hashtag suggestions and a matched destination.